# Memo to Finance: Reading the Claude Opus 4.5 Rate Card

You asked why our Claude API spending on Claude Opus 4.5 involves so many different rates. All prices below are per million tokens (MTok).

**Base rates.** Input costs $5 and output costs $25.

**Prompt caching.** Writing content to the cache costs more than plain input: $6.25 for a 5-minute write and $10 for a 1-hour write. Reading cached content back costs $0.50, one tenth of the base input rate.

**Batch API.** Batch requests are half price in both directions, which works out to $2.50 for input and $12.50 for output on Claude Opus 4.5.

**What the forecast should change.** Claude Opus 4.5 is deprecated, and its recommended replacement, Claude Opus 5.6, lists at $4 input and $20 output. A month of 40M input tokens and 8M output tokens costs $200 + $200 = $400 at the old base rates. The same token counts cost $160 + $160 = $320 at the new ones. The newer model also brings a 1M-token context window in place of 200K, 128K max output in place of 64K, and an October 2026 reliable knowledge cutoff in place of May 2025.

Please do not copy the 10% cache-read formula into the new forecast, because the percentage depends on the model:

- 5% of base input on Claude Opus 5.6, Claude Opus 5.5, Claude Sonnet 5.6 and Claude Sonnet 5.5
- 2.5% on Claude Fable 5.2, Claude Fable 5.1, Claude Mythos 5.2 and Claude Mythos 5.1
- 10% on other models, including Claude Opus 4.5

For 100M cache-read tokens, that means $50 on Claude Opus 4.5 and $20 on Claude Opus 5.6.